# Review comments on a self-hosted runner change for PR Steward

The change under review prepares self-hosted runners for PR Steward, which pushes commits to GitHub pull requests. It installs Claude Code v2.1.317, copies a `CLAUDE.md` onto each runner, leaves a GitHub token readable by sessions, and sets this variable:

```bash
CLAUDE_CODE_AUTO_MODE_SERVER=0
```

**On the version.** v2.1.317 meets PR Steward's minimum for self-hosted runners until February 16, 2027. From that date the runners must have Claude Code v2.1.345 or later. Please schedule the runner update for auto mode before then, and keep upgrading as Claude Code releases come out.

**On the variable.** Setting `CLAUDE_CODE_AUTO_MODE_SERVER` to `0` is temporary. Make sure that our proxy, and any gateway, lets auto mode's server review pass through. Once that's confirmed, delete the line.

**On the `CLAUDE.md`.** PR Steward won't read this copy. In a self-hosted environment it skips `CLAUDE.md` and rules files on the runner, those in the runner's checkout of the pull request, and a managed `CLAUDE.md`. Move these instructions to the repository's default branch.

**On the token.** This is the blocking comment. The limits on PR Steward's approvals and merges are described only for sessions that Anthropic hosts. On our runners, any GitHub credential that a session can read lets Claude reach GitHub directly. If an approval is made through that token, Anthropic's service can't refuse it, and GitHub can count it among our required approvals. Please explain why sessions need to read this token, or remove it.